**If Claude asks for three tools in one turn, does the Cookbook's multi-agent harness run them one after another?**

They run concurrently. The agent loop in the Claude Cookbook's Python notebook "Multi-agent teams under latency pressure and budgets" gathers all of a turn's `tool_use` blocks at once:

```python
results = await asyncio.gather(
    *(call_tool(hub, clock, name, b, dispatch) for b in calls)
)
results[-1]["content"] += hub.drain(name)
messages.append({"role": "user", "content": list(results)})
```

The notebook's `call_tool` function runs one call and returns `{"type": "tool_result", "tool_use_id": block.id, "content": out}`. The second statement handles team mail: `hub.drain(name)` empties the agent's inbox, and any messages from other agents are appended to the content of the last tool result. All results then go back to the Messages API in one user message.